# Worked example: one uninstall request in the Legal Builder Hub

Suppose a lawyer installed a community skill through the Legal Builder Hub, the skill discovery and installation plugin in Anthropic's claude-for-legal repository, and now asks to have it removed. The steps below follow what the plugin's `uninstall` skill instructs Claude to do, assuming the skill passes the eligibility checks as a hub-installed community skill.

**Loading the procedure.** Before any substantive work, Claude is to load `skill-manager`. That reference skill contains the detailed workflows for uninstalling, disabling and re-enabling skills, and its `uninstall` workflow is the one to run against the skill the lawyer named.

**Showing what will go.** No file is to be removed until the lawyer has confirmed. Claude is told to list every path that will be deleted and to continue only on an explicit `yes`.

**Recording the removal.** If the lawyer answers `yes` and the uninstall goes ahead, Claude is to append an entry to `install-log.yaml`, the hub's install log. The entry carries the action `uninstall` and a timestamp, which keeps the audit trail intact.

**A different answer.** The lawyer might read the list of paths and reply that the skill only needs to stop running for now, and that its configuration should be preserved so it can be re-enabled later. That reply is not a `yes`, so deletion is not to proceed. For a user who wants the skill stopped and the files kept, the instruction is to suggest `/legal-builder-hub:disable` in place of uninstalling.